**Why a store's directory vanishes after a self-hosted session**

Look under `/mnt/memory` after your worker is done with a Claude Managed Agents session, and the store's directory is gone. That is expected behavior for memory stores in self-hosted sandboxes, a beta feature. The directory exists only between the worker claiming the session, when it gets created, and the worker finishing with it, when it gets deleted. The memory store keeps the lasting copy of each memory. The directory in question is the store's `mount_path`, spelled `mountPath` in Java and PHP and `MountPath` in C# and Go.